**A host is on the credential but the sandbox cannot reach it**

Sandbox code in Claude Managed Agents (beta) may be unable to reach a service even though a vault credential names that service's host. Two separate settings are involved. The environment decides which hosts the sandbox can contact, and a `limited` cloud environment does this through `allowed_hosts`. The credential decides only which hosts' requests carry the real secret. For an authenticated request to go through, the host has to be permitted by the environment as well as by the credential's `networking` setting.